**`CLAUDE_CODE_AUTO_MODE_SERVER`**

`CLAUDE_CODE_AUTO_MODE_SERVER` is a Claude Code environment variable tied to the auto mode classifier. In version 2.1.278 (September 19, 2026), setting it to `0` opted out of the server-side classifier, which that release had made the default and which does not charge for classifier overhead. The opt-out was given for Bedrock, Vertex, Foundry and gateways.

```bash
CLAUDE_CODE_AUTO_MODE_SERVER=0
```